**Worked example: a shipping tracker installed as a desktop app from Claude**

Anthropic cites a tracker for the orders that need to ship that day as one of the ways people now use Claude artifacts, alongside a meeting prep page that regularly pulls from calendar and email. Artifacts began as outputs to share, like a chart or a webpage. Anthropic's argument for "Install as app," announced in beta on November 24, 2026, is that a tool relied on for work should open like any other app and remind its user when something needs attention. Suppose someone builds such a tracker.

**Building.** She describes the tracker to Claude, tries it as an artifact, and clicks "Install as app." She doesn't package or sign anything. Because the app uses her Claude account, it involves no API key and no separate login.

**Running.** The tracker now has its own icon and opens in its own window instead of inside Claude. She can share it with others. It needs her permission before it can interact with her computer, and how much to allow is her choice.

**Granting permission.** She wants reminders, so the app asks to send notifications. That request belongs to the "App permissions" level, which covers common features that Claude can tightly control. Always-on-top windows and listening for global shortcuts are other examples.

**Editing.** Later she changes the artifact. Her earlier permission applied only to the version she approved, so Claude asks again, even though the edit was her own. The same happens after every update. If part of her tracker came from another website, however, that part could change without Claude asking her again.